**Q: I'm new to the enterprise-search plugin. My understanding is that if a search only turns up two or three things, Claude is meant to show me all of them instead of condensing. Is that right?**

Yes, that is what the plugin's knowledge-synthesis skill instructs. This skill, part of Anthropic's knowledge-work-plugins repository, treats 1-5 results as a small result set and says: "No summarization needed — give the user everything". Claude is told to open with a direct answer synthesized from the results, present each result's detail with context, and close with full attribution of where the information came from. The template looks like this:

```
[Direct answer synthesized from results]

[Detail from source 1]
[Detail from source 2]

Sources: [full attribution]
```